The `logging` field of `ServerCapabilities`, the Model Context Protocol (MCP) type describing what a server may support, is present if the server supports sending log messages to the client. It is deprecated as of protocol version 2026-07-28 under SEP-2577. Deprecation does not remove it at once: the field remains in the specification for at least twelve months. The minimum baseline declaration is an empty object.

```json
{ "logging": {} }
```